A note-taking app shows Claude's meeting summaries as they are generated. Its developer appends every streamed fragment to one long string, which works until a reply contains more than one kind of content and the pieces get mixed together.

The Claude Messages API labels each fragment so that it can be placed correctly. A reply is made of content blocks, and in a stream each `content_block_delta` event contains a typed `delta` that updates the `content` block at the given `index`. A text block's update looks like this:

```sse
event: content_block_delta
data: {"type": "content_block_delta","index": 0,"delta": {"type": "text_delta", "text": "ello frien"}}
```

The fragment can begin or end mid-word, as `"ello frien"` does. The developer should keep one buffer per `index`, check `delta.type`, and append `delta.text` to that block's buffer when the type is `text_delta`.